**Reply message for a pending programmatic tool call (Claude API, JSON)**

A programmatic tool call is one that Claude's code makes from the code execution container, using tool version `code_execution_20260120` or later. The application answers it with a `user` message such as this valid one:

```json
{
  "role": "user",
  "content": [
    {
      "type": "tool_result",
      "tool_use_id": "toolu_01",
      "content": "[{\"customer_id\": \"C1\", \"revenue\": 45000}]"
    }
  ]
}
```

The outer `content` array holds a single `tool_result`. Inserting `{"type": "text", "text": "What should I do next?"}` into that array would turn the message invalid.